**Checking a destination without altering it**

An administrator may want to probe a telemetry destination and keep its configuration, `state` and `delivery_health` exactly as they are. The Claude API's test call allows this: a passing test does not update those values, and neither does a failing one. The call is the beta organization endpoint Test a Telemetry Destination, at `/v1/organizations/telemetry_destinations/{destination_id}/test`.